Three factories in the same group each describe a motor in their own way, and the group's data architect wants one set of definitions that all of them can draw on. Timebase Atlas, a knowledge graph for industrial data, has shared libraries for this purpose. A library holds reusable entity types, properties, data types, enumerations, relationships and functions, and several domains import it. The Timebase Atlas plugin on the Claude marketplace includes a component called build-library, which creates a shared library or extends an existing one. The architect could use build-library to define the motor type once and have each factory's domain import it, then use the same component later to add further definitions.